**Response of Update a Vault**

Update a Vault (`POST /v1/vaults/{vault_id}`), in the Claude API's Managed Agents beta, returns a `BetaManagedAgentsVault` object describing a vault, the store of credentials that agents use during sessions. The example 200 response has seven fields: `id`, `archived_at`, `created_at`, `display_name`, `metadata`, `type` and `updated_at`.

```json
{
  "id": "vlt_011CZkZDLs7fYzm1hXNPeRjv",
  "archived_at": null,
  "created_at": "2026-03-15T10:00:00Z",
  "display_name": "Example vault",
  "metadata": {
    "environment": "production"
  },
  "type": "vault",
  "updated_at": "2026-03-15T10:00:00Z"
}
```